**Console or code: where each job gets done**

An agent for Claude Managed Agents (beta on the Claude API and Claude Platform on AWS) can be shaped in the Claude Console and then run from an application. This comparison sorts four common jobs between the two places.

**Checking the system prompt and tool selection: Console.** The inline session runner is the fastest way to see whether the prompt and the chosen tools produce the behavior you expect. It launches a test session directly after the agent is configured.

**Watching what the agent does with a test message: Console.** Inside that test session you send messages and follow the event stream, all on the configuration page itself.

**Obtaining the API request for the configuration: Console first, then code.** While you edit the fields, Console displays the equivalent API request. Copy it into your code once you are satisfied, and you avoid composing it by hand.

**Starting sessions from your application: code.** Console supplies the agent ID and the environment ID, and your program passes them in. With the Python SDK the call has this shape:

```python
session = client.beta.sessions.create(
    agent="agent_01J8XkN5uT3vHpLqRfWdY2",
    environment_id="env_01K2mPsT7hNwR4jXuLvCqD8",
    title="Recipe planner run",
)
```

The two ID arguments are named differently. The agent ID is passed as `agent`, not `agent_id`, while the environment ID is passed as `environment_id`. The `title` argument labels the session.